Twenty tools make up one geospatial connector in the Claude marketplace. Five have "project" in the name: `create_project`, `get_project`, `list_projects`, `project_schema` and `query_project`. Two mention counties (`add_county_of_choice`, `find_county`), two runs (`get_run`, `stop_run`), two imports (`get_import`, `import_rows`) and two skills (`list_skills`, `save_skill`). The remaining seven are `approve_step`, `get_upload_link`, `maia_guide`, `respond`, `save_to_maia_memory`, `search_docs` and `send_message`. The connector belongs to MAIA, a research engine for questions about places in the United States.